**Q: If I add an allow rule in Claude Tag, does that switch off the permission checker for the channel?**

No. Claude Tag sessions run in auto mode, where a permission checker reviews each upcoming action and can flag or stop it. An auto mode allow rule pre-approves one action in a scope's sessions (a scope is a channel, a workspace, or your whole organization), so Claude runs that action there without being stopped. Every other action still goes through review.

The exemption has real reach, though. After you add a rule, Claude performs the actions it names in every channel the scope covers, and nobody approves them in the moment. Keep each rule narrow for that reason.